Months ago, a greenhouse-monitoring startup pasted its identity server's public keys into its Claude Platform issuer settings. Last night the server rotated its signing keys, and now every sensor-summary job is refused. The team has waited an hour, hoping it would recover.

It won't recover on its own. Supplying keys by hand is the `inline` JWKS mode of Workload Identity Federation, in which Anthropic makes no outbound request and performs no automatic key refresh. Once the identity provider rotates its signing keys, all token exchanges fail signature verification until you update the issuer configuration with the new JWKS.

Put the new JWK objects in the issuer's `jwks` field, using the `keys` array from the JWKS document without its wrapper object:

```json
{ "type": "inline", "keys": [...] }
```

The team should make this update part of every future key rotation.